Residents text a laundromat's bot to ask which washers and dryers are free, and the code always insists on a call to one particular lookup function. Looping over several Claude models with the OpenAI SDK, the developer sees some of them answer with a 400 error.

The cause is `tool_choice`, which Anthropic's OpenAI SDK compatibility layer supports with limits. On some models, forcing a tool call is refused, whether the value is `"required"` or a named function. Those models should be sent `"auto"`:

```python
tool_choice="auto"
```

With that value the call is no longer forced, so the bot needs to handle a reply that contains no tool call. Its `parallel_tool_calls` setting can stay as written, since the layer fully supports that field.